# Checking whether a Claude model can be used in a batch

If a Claude model is active, it can process batched requests; `claude-opus-5-5`, `claude-sonnet-4-6` and `claude-opus-4-5-20251101` are three examples. The platform is the other thing to confirm. Claude Models on Google Cloud (Anthropic managed), Claude Platform on AWS and the Claude API all offer asynchronous batch processing with stable status, through the Message Batches API.